Renaming a credential that Claude uses from Slack doesn't require resending all of its settings, because anything you leave out stays as it was. Lists behave differently: whatever list you send becomes the whole stored list, so include every entry that you want to keep. These rules apply when you swap in a new secret or edit the name, hosts, or paths of a Claude Tag Bundle credential through a credential update in the Claude Tag API, a beta for Claude Enterprise organizations only.